A build engineer made his CI job hold at startup until its MCP servers connect. One server needs about eight seconds on a cold runner, and Claude Code stops waiting after five.

Five seconds is the default of `MCP_CONNECT_TIMEOUT_MS`. The variable sets how long, in milliseconds, blocking MCP startup waits in a non-interactive session for the connection batch before snapshotting the tool list (default: 5000). It applies in two cases: when `MCP_CONNECTION_NONBLOCKING=0`, or for servers marked `alwaysLoad: true`. His job uses the first, so he extends the wait:

```bash
export MCP_CONNECTION_NONBLOCKING=0
export MCP_CONNECT_TIMEOUT_MS=15000
```

This is distinct from `MCP_TIMEOUT`, the timeout for MCP server startup, which defaults to 30000 milliseconds.